Twelve field engineers file inspection reports, and each asks Claude to format them in a different improvised way. Their manager, Anselm, notices that some of the wordings were never tried before being used on real reports. He asks the team's developer for instructions that are vetted first and identical for everyone.

Prompts on a Model Context Protocol (MCP) server answer both requests. An MCP prompt is a pre-written instruction template that the server defines and clients use. It provides quality control, because the server's author can test and refine the prompt before users see it, for instance in the MCP Inspector's Prompts tab. It also provides consistency, because everyone gets the same high-quality prompt instead of improvising. The developer defines the formatting prompt once on the server, in Python with `@mcp.prompt`, and all twelve engineers use it.